**Organization analytics are list-only in the Python SDK**

Organization analytics can be listed in the Anthropic Python SDK, and listing is the only operation: each resource has `list(**params)` and nothing else, always a GET below /v1/organizations/analytics/. Usage and cost data come from `usage`, `cost`, `usage_report`, `cost_report`, `user_usage_report` and `user_cost_report`. The remaining eight resources are `summaries`, `users`, `projects`, `apps.chat.projects`, `connectors`, `plugins`, `skills` and `artifacts`. All of them hang off the beta path `client.beta.organization.analytics`.

```python
client.beta.organization.analytics.cost_report.list(**params)
client.beta.organization.analytics.apps.chat.projects.list(**params)
```